`GET /v1/compliance/apps/sessions/local` is the "List local sessions" operation in Anthropic's Compliance API. It lists local sessions across the organizations that the key making the request may read. The path has no organization identifier in it, and the listing covers the organizations open to that key.

```http
GET /v1/compliance/apps/sessions/local
```